**Hook timeouts and undecided agent hooks in Code Mode**

A `PreToolUse` hook that runs past its time limit leaves a tool call with no decision, and so does an agent hook that ends without deciding. In Claude Code sessions that use experimental Code Mode, where Claude's JavaScript makes tool calls, either case can end in a refused call. Once Claude has run code, calls that it makes outside code can be refused this way as well. The error text that identifies both cases is `the hook did not finish`.